**The `session_id` field of a dream**

`session_id` on a dream object is the ID (`sesn_...`) of the session that runs the dream. A dream is an asynchronous job of the Claude API, created with the beta endpoint `POST /v1/dreams`, that reads a memory store and past sessions and writes a reorganized store. The field is `null` if the dream's session hasn't started. Once it has a value, streaming that session's events lets you follow what the dream reads and writes.

```json
"session_id": "sesn_..."
```